"Why does my setup script keep getting refused when the bucket ID is right?" asks a developer working on a shift-scheduling assistant. The script calls the Admin API to attach an Amazon S3 bucket as customer-owned storage, the Enterprise Frontier Safeguards (EFS, in beta) option that keeps a workspace's Sealed Safety Data in the customer's own cloud account.

Two values of `error.details.error_code` point to the organization rather than the bucket. With `baa_confirmation_required`, the organization has a Business Associate Agreement (BAA). The next step happens in the Claude Console: turn on EFS there and select the checkbox about protected health information. With `workspace_policy_violation`, the organization's policy refuses the request, for example because it requires Anthropic Human Review, which EFS needs off.

A request that fails with either code changes nothing, unless its `message` lists changes that were saved.